Two prompt versions for a Claude-powered recipe assistant score a few points apart, and the developer cannot say whether the gap means anything. He has been judging it by feel. What he needs before hill-climbing, the loop of editing the app and re-running a fixed eval, is the eval's noise floor.

The noise floor is the half-width of the paired-difference confidence interval at the current n × R, where n is the number of cases and R is the number of repetitions (reps) per case. It is computed on the metric being optimized, from the baseline at the rep count it really ran with. If his eval has 40 recipe requests run 3 times each, the figure is calculated at 40 × 3, and not at some larger size he hopes to run later.